`Anthropic\Client`, the client class of the Anthropic PHP SDK, needs no tracing arguments in a console-tracing setup: the OpenTelemetry tracer provider is registered globally and the client is a plain `new Client()`. A client that should use a specific provider receives it through the `tracerProvider` key of the `openTelemetry` option.

```php
Sdk::builder()
    ->setTracerProvider($tracerProvider)
    ->setPropagator(TraceContextPropagator::getInstance())
    ->buildAndRegisterGlobal();

$client = new Client();

// With a specific provider:
$other = new Client(openTelemetry: ['tracerProvider' => $tracerProvider]);
```